**Claude Fable 5.1 is marked "legacy", which I take to mean it's already shut off. And we run several other Claude models too. Is there one place to see how long each will stay around?**

Legacy does not mean retired. Claude Fable 5.1 has the status Active (legacy): it is still available, and its retirement will come no sooner than September 1, 2027. Claude Fable 5.2 is the current Fable model, and Anthropic suggests that you consider migrating to it.

For all of your models at once, check the Claude Platform "Model deprecations" page at https://platform.claude.com/docs/en/about-claude/model-deprecations. It gives the lifecycle status and the retirement commitments for every Claude model, so you can look up each one you run in the same place.